**Choosing a folder for agents, styles, workflows, and themes**

File type and purpose decide where a component goes in a Claude Code plugin whose manifest doesn't specify another path. A theme is a JSON file and belongs in `themes/`. A workflow is a `.js` file and belongs in `workflows/`. Output styles and agents are both Markdown, stored in `output-styles/` and `agents/` respectively. Nesting has an effect for agents: because subfolders become part of the agent name, the folder structure inside `agents/` shapes what each agent is called. All four directories sit at the plugin root.